# Path placeholders in Claude Code hooks

A hook is a handler that Claude Code runs automatically at a point in its lifecycle, and command hooks often call a script on disk. The working directory at the moment a hook fires isn't a dependable base for that script's path, so Claude Code supplies three placeholders. They anchor a path to the project or plugin root regardless of the working directory.

| Placeholder | Points to | Use it for |
| :- | :- | :- |
| `${CLAUDE_PROJECT_DIR}` | The directory the session started in | Scripts kept in the project |
| `${CLAUDE_PLUGIN_ROOT}` | The plugin's installation directory | Scripts bundled with a plugin |
| `${CLAUDE_PLUGIN_DATA}` | The plugin's persistent data directory | Dependencies and state that should survive plugin updates |

The first placeholder has two refinements. A session launched with the `--worktree` flag starts in the worktree, so `${CLAUDE_PROJECT_DIR}` is that worktree. On Claude Code v2.1.345 or later, running `/cd` changes the value for one group of hooks: command hooks defined only in the new directory's settings receive the new directory.

Hooks aren't the only consumers of the project path. Claude Code also puts `CLAUDE_PROJECT_DIR` in the environment of stdio MCP servers and plugin LSP servers, so those processes can read it as an environment variable.

A hook's command can be written in exec form or shell form. Exec form is the preferred choice for any hook that references one of these placeholders. A hook written in shell form should put double quotes around each placeholder, as in `"${CLAUDE_PROJECT_DIR}"/scripts/security-check.sh`.